# Case study: a ranking shortcut that picked the wrong advisors

A developer runs ticket-sorting workers on several Claude models and adds the Claude API advisor tool (beta `advisor-tool-2026-03-01`) so that each worker's model, the executor, can consult an advisor model. To select advisors, the developer assumes Opus outranks Sonnet and Sonnet outranks Haiku, and allows any advisor of equal or higher family.

The rule approves `claude-opus-4-6` for the `claude-sonnet-5` and `claude-haiku-5-5` workers. Both requests fail with `400 invalid_request_error`. Those two executors accept 15 advisors: six Fable and Mythos models (versions 5, 5.1 and 5.2), five Opus models (`claude-opus-4-7`, `claude-opus-4-8`, `claude-opus-5`, `claude-opus-5-5`, `claude-opus-5-6`), three Sonnet models (`claude-sonnet-5`, `claude-sonnet-5-5`, `claude-sonnet-5-6`) and `claude-haiku-5-5`.

The rule also blocks valid pairs. A `claude-opus-4-6` worker accepts those 15 and itself, which makes `claude-haiku-5-5` and `claude-sonnet-5` legal advisors for it. A `claude-opus-4-8` worker may use `claude-sonnet-5-5`.

Family ranking mishandles the older Sonnet and Haiku too. It offers `claude-sonnet-4-6` to the Haiku 5.5 worker, yet only `claude-haiku-4-5` and `claude-sonnet-4-6` executors accept it; those two accept all 17 advisor models. It offers `claude-haiku-4-5` to itself, and that model advises no executor.

The developer replaces the ranking with a lookup keyed on exact model IDs, and records the payload form per advisor, which also depends on the version. Encrypted `advisor_redacted_result` content comes from Claude Haiku 5.5, Sonnet 5.5 and 5.6, Opus 5, 5.5 and 5.6, and Fable and Mythos 5, 5.1 and 5.2. Claude Opus 4.8 returns readable `advisor_result` text.